**Q: I'm new to the Pitch Agent plugin in Anthropic's anthropics/financial-services repository. I noticed that its pitch-deck skill has a file full of formulas. I assume that's so it can work out market sizes and multiples from scratch when building a deck?**

That isn't the file's purpose. The file, `calculation-standards.md`, is titled "Calculation Verification Reference", and it exists for checking numbers that someone has already calculated. It assumes that the input material for a deck, which it calls source data, already contains calculated figures such as projections, valuation multiples and market shares. Its formulas and guidelines are used to verify that those pre-calculated values are accurate before they go into a template. The order is verification first, then populating the template.